`relaunchEnforcementHours` sets the time after which Claude Desktop enforces a restart. From v20.12914.0 (2026-12-31), when that time is up, the restart also waited up to 6 hours for uploads, imports, and commands in a Terminal tab. It waited up to 6 more hours while a Mac's keychain is locked, not counting sleep. With the value `0`, the restart doesn't wait for these.